**Q: I assumed the models Magnific used before Claude were just bad across the board. Was that the problem?**

No, the weakness was narrower. Francisco Castro, VP of Engineering at the AI creative platform Magnific, said: "Earlier orchestration models were fine for single-step prompt rewriting but struggled with long, multi-step creative tasks." An orchestration model is the one that directs the platform's generative tools. Castro named three ways those models failed: "They lost track of the brief across turns, called the wrong tool, or stopped before the job was done." This mattered because Magnific's professional users had come to describe an outcome and expect the system to plan the steps, pick the models and see the job through.